A developer who has run `gcloud auth application-default login`, a process with `GOOGLE_APPLICATION_CREDENTIALS` set, a GKE or Cloud Run service with workload identity, and code on GCE or Cloud Functions reading the metadata server can all reach Claude through one mechanism. The Anthropic Python SDK's `AnthropicGoogleCloud` client finds these via `google.auth.default()`, waits until its first request to load them, and keeps them cached as long as the client exists. The mechanism is Application Default Credentials (ADC), the recommended authentication mode for this client.